**I'm new here and no company organization showed up when I signed up for the Claude Console. Could a teammate get me in, or does it have to be an Admin?**

A teammate can help. You can join a Claude Console organization through an email invitation, and either an Admin or an existing member of the organization may send you one.

The option you were looking for at signup is organization discovery, which lets people find and join their company's organization with a business email address. An Admin must enable it first, and it's unavailable when the organization has single sign-on (SSO) enabled. An email invitation is a separate way to join.